Async tools are eligible for ZDR (zero data retention), though restrictions apply to Covered Models. The feature, stable on the Claude Messages API for select models, lets an application send a slow tool's result after first reporting the call as running. Used without a message thread, it adds no storage of its own. A message thread isn't ZDR eligible, and on one the thread's own retention applies to the entire conversation, running calls included.